Request-level settings can invalidate the Claude prompt cache just as prompt text can. On the Claude API, these changes break it:

- a different `effort` value
- a different thinking configuration
- a different `speed` setting
- an edited system prompt
- an edited tool definition

Structured outputs add another case: changing the output format invalidates the cache for that conversation. After any of these, the affected part of the prefix is written again instead of read.